Projection Assumptions is marked CRITICAL in Task 5 (Report Assembly) of the initiating-coverage skill, from the equity-research plugin in Anthropic's anthropics/financial-services repository. The skill says this part of the report "separates amateur from professional analysis." It must proceed product-by-product, with 8-12 points per product, and region-by-region, with 6-8 points per region. It must also include assumptions for margin, opex (operating expenses), capex (capital expenditure) and working capital.